**Claude Fable 5.1 capability gains by effort level**

Claude Fable 5.1 improves on Claude Fable 5 across effort levels, with the biggest improvements at the higher settings. Effort is the control that trades intelligence against latency and cost, and its default is `high`. One reference point helps with planning: Claude Fable 5.1 at `medium` delivers results roughly matching Claude Fable 5 while costing less. Stepping down to `medium` or `low` makes sense only where your evals show that quality holds.